The 7-day wait for subscriber API credits applies to new Claude Max, Ultra, and Team subscribers, who can claim the included Claude API credits once they've spent 7 days on an eligible plan. The plan must also be active and in good standing. People who aren't eligible see no API credits in their settings page. Anyone who believes they qualify and still sees none should contact support.